# Code Review: A Pull Request That Adds CLAUDE.md

*The pull request adds CLAUDE.md, the context file Claude Code reads at the start of each session. The author placed it at the repo root. The reviewer is a code owner.*

**On the location.** Approved. Checking the file into Git at the root gives the whole team one shared version, and it is why this change gets a review like any other code. Version control also makes the instructions the agent works to reviewable and auditable. Our conventions are applied through this file, Git history logs each change, and code owners approve those changes in PR review.

**On the content.** This looks like the full output of `/init`. Please reduce it to what a new joiner needs on day one. Keep the build, test, and lint commands, the conventions that matter, and whatever Claude keeps getting wrong.

**On the commands.** For a pattern, see the insurer's portal example in Claude Academy's AI-native SDLC playbook, which lists each command exactly and adds a short usage note:

```markdown
## Commands
- Build: make build
- Test: make test (unit), make itest (integration, needs docker)
- Lint: make lint (runs in CI; fix before pushing)
```

Those notes separate unit tests from integration tests, flag that the latter require docker, and say when lint problems should be fixed. Our own commands could be written in the same style.

**On follow-up changes.** Expect more pull requests against this file. The rule we should work by is that a second occurrence of a mistake by Claude earns a correction in CLAUDE.md.